**`/claude-api` and `/reload-plugins` in Claude Code**

`/claude-api` is a skill added in Claude Code 2.1.69 for building applications with the Claude API and the Anthropic SDK. `/reload-plugins`, introduced in the same release of Anthropic's agentic coding tool, is a command that activates pending plugin changes without a restart.

```
/claude-api
/reload-plugins
```